**Q: A teammate already took our Sonnet 4.5 app to Claude Sonnet 5.6, and I'd love to borrow her notes. My app is on Claude Sonnet 4, though. What would I miss?**

You would miss two items and carry one extra. The Claude Sonnet 4 checklist for Messages API code adds these steps, which the Claude Sonnet 4.5 checklist doesn't have:

1. Update the text editor and code execution tools.
2. Handle the context window stop reason.

The extra item in her notes is replacing the `output_format` parameter. That step is listed for Claude Sonnet 4.5 and Claude Haiku 4.5, and the Claude Sonnet 4 list omits it. If you also maintain code on an earlier Sonnet model, such as Claude Sonnet 3.7, the Claude Sonnet 4 steps cover it.